The founder of a coworking space app assumes that when a front-desk trainee chats with the room-booking agent, the agent calls the booking MCP server with the trainee's limited permissions. The agent runs on self-hosted Claude Managed Agents, whose server fetches the OAuth tokens.

That assumption is wrong with workload authorization grants (WAG, in beta), which are part of agent identity. A grant is a short-lived JSON Web Token that the server signs and trades for an access token, and it identifies the agent, not a user. Whoever can start or message the agent's sessions uses the agent's access. If the agent's access lets it cancel any booking, a trainee who can message its sessions is using that same access.

The founder should therefore review two things together: what the authorization server allows this agent, and who can start or message its sessions.